**Q: We launched last week, got a Hacker News bump, and signups are flying! Does that mean we've found product-market fit?**

Not yet, going by Anthropic's "The Founder's Playbook: Building an AI-Native Startup," which warns that early traction is not the same as product-market fit. It attributes launch energy to ephemeral forces: a founder's friends, prospective buyers at an investor's other portfolio companies, or a Hacker News headline that drives a spike. None of these, the guide says, reliably predicts what happens at week six or week twelve, when the initial boost has faded. It defines evidence of product-market fit as proof that a specific, identifiable group of users values the product enough to return to it, pay for it or tell others about it.